A nightly Java job that submits prompts to the Claude Message Batches API has to pause until processing ends. It does so by looking at the status, resting for an interval such as a minute, and fetching the batch again by its ID. The refreshed object replaces the old one each time:

```java
while (!batch.processingStatus().equals(MessageBatch.ProcessingStatus.ENDED)) {
    Thread.sleep(60_000);
    batch = client.messages().batches().retrieve(batch.id());
}
```

After the loop exits, `batch.requestCounts().succeeded()` gives the success count. The Anthropic Java SDK call doing the refresh is `client.messages().batches().retrieve(...)`.